Four models that can keep working during a slow tool call on the Claude API aren't listed for that capability on Amazon Bedrock: Claude Sonnet 5.6, Claude Opus 5.6, Claude Mythos 5.2, and Claude Fable 5.2. A Bedrock developer can pick instead from Claude Haiku 5.5; Claude Sonnet 5 or 5.5; Claude Opus 4.8, 5, or 5.5; Claude Mythos 5 or 5.1; and Claude Fable 5 or 5.1. That set is the Amazon Bedrock list for the Messages API's async tools, distinct from the list for Amazon Bedrock (bedrock-runtime).